A physics graduate student named Tomás wants Claude to look over the data-analysis scripts that his lab keeps on GitHub. He tries to pull the code into Claude for the first time and lands on a GitHub page instead of a list of files. He wonders whether he clicked the wrong thing.

Nothing went wrong. Tomás is using Claude's GitHub integration, which connects repositories directly to Claude, and a user has to be authenticated with GitHub before the integration can be used. Anyone who is currently unauthenticated gets redirected to GitHub to authenticate first. Tomás should complete that step on GitHub. After that he can use the integration, adding repository files to a chat through "+" and "Add from GitHub", or to a project through "+" in the project knowledge section and "GitHub".